**Q: So thinking is just a switch, I hope? I'd love to turn it on and leave the rest of my Claude API request alone.**

Don't count on that. Requests that use thinking are subject to limits that apply when thinking is used, so retest your existing requests after you turn it on.

The Claude API also checks how thinking is configured and returned. Each of these mistakes produces a 400 `invalid_request_error`:

- Sending `budget_tokens` with adaptive thinking, which takes no token budget. Remove it and set effort.
- Putting a thinking block in a `user` message. It belongs in the assistant message it came from.
- Ending the request with an assistant message whose last block is `thinking`. Add a `user` message after it, or remove the cut-off message and resend with a higher `max_tokens`.